**Booking a callback on a Zoom Contact Center queue**

To find a queue's availability for scheduled callbacks, call GET `/contact_center/queues/{queueId}/scheduled_callbacks/supportive_slots` in the Zoom Contact Center API (`Listqueuescheduledcallbacksavailability`). The callback itself is scheduled with POST `/contact_center/queues/{queueId}/scheduled_callbacks/events`, whose ID is `Scheduleacallbackonaqueue`. If an attendee must come off a scheduled callback event, DELETE `/contact_center/queues/{queueId}/scheduled_callbacks/attendees/{attendeeId}` removes them; that operation is named `Deleteascheduledcallbackforanattendee`.